A public library system runs four services on the Claude API, and its developer has been tracking one "response time" figure for all of them. That single figure hides what each user is waiting for. The `/claude-api latency-optimize` workflow assumes a different wait for each kind of application:

- The research agent, whose patrons want the finished reading list, is timed on the whole task.
- The streaming help chat and the phone voice line are timed to first visible output. For voice, that means the first text.
- The catalog service that calls Claude under a timeout is a machine caller with a deadline, so the whole call is measured at a high percentile against that deadline.
- The nightly record-enrichment job has a finish time, so the figure is the whole job's wall-clock time at production's concurrency.

These are defaults, stated as assumptions.